Two steps bring a Go module from a host outside Anthropic's well-known public list into a `limited` Claude Managed Agents (beta) cloud sandbox. Step one is in the environment, shown with the Python SDK. Include any other host that holds the module's code.

```python
environment = client.beta.environments.create(
    name="go-other-host",
    config={
        "type": "cloud",
        "networking": {
            "type": "limited",
            "allowed_hosts": ["go.example.com"],
        },
    },
)
```

Step two repeats every session: before fetching, the agent runs `go env -w GOPRIVATE=go.example.com`, with commas between hosts if there are several. `GOPRIVATE` turns off verification against `sum.golang.org`, which makes it suitable for trusted hosts only.